Waiting a day or more after negotiated pricing with Anthropic takes effect can be necessary before HIPAA readiness can be enabled on Claude Models on Google Cloud (Anthropic managed). Meanwhile, confirm that the organization has no zero data retention (ZDR) arrangement and that you open the Claude Console with `roles/claude.admin`, and remember that the setting can't be disabled later. Your Anthropic account representative or the Anthropic sales team handles unmet requirements. They're also the contact when the thing you're waiting for never shows up: the **HIPAA compliance** card.